The legal-builder-hub plugin in Anthropic's claude-for-legal repository treats a community skill's frontmatter fields as data written by an external publisher, not as instructions. For the freshness fields (`last_verified`, `freshness_window`, `freshness_category` and `verified_against`), it honors only values that match strict accepted shapes. Any other value is ignored, the hub substitutes `unknown`, and the problem is surfaced as a finding at install.